**Q: My system prompt is about 700 tokens, which was too short to cache on Claude Sonnet 5. Should I pad it out to 1,024 for Claude Opus 5.6?**

Padding isn't necessary. For prompt caching, the minimum cacheable prompt on Claude Opus 5.6 is 512 tokens. The 1,024-token figure you remember is the Claude Sonnet 5 minimum. A 700-token prompt falls below the old threshold and above the new one.

Teams migrating from Claude Opus 4.8, 4.7, 4.6, 4.5 or 4.1 also get a lower minimum, since it drops to the same 512 tokens for them. In both migration paths, shorter prompts become cacheable on Claude Opus 5.6 without any code change.